Everything looked fine when a ticket-triage service for a theater chain shipped its upgrade to the `anthropic` Python SDK 1.x: no crashes and no import errors. Days later an engineer noticed that Sentry showed outgoing calls to the seating system but none to Claude.

The gap comes from the SDK's HTTP layer. Version 1.x sends requests through `httpx2`, a fork of `httpx`, while Sentry's `httpx` integration works by patching `httpx`. Tools built that way keep importing normally and silently stop seeing the SDK's requests, so nothing fails loudly.

The same applies to OpenTelemetry's `HTTPXClientInstrumentor`, `respx`, `pytest-httpx` and `vcrpy`. An application restores their view by calling `httpx2.alias_httpx()` before any of them, or `httpx` itself, is imported. That call makes `import httpx` resolve to `httpx2` for the whole process.